One consultant builds chatbots for three hotel groups, each keeping its encryption key in a different cloud. She wrote a single setup note, "put the organization ID on the key," and it produced failed checks.

Customer-managed encryption keys (CMEK) on Claude Platform tie a key to the Anthropic organization in a provider-specific way, and an error there fails verification:

| Provider | Where the organization goes | Detail to get right |
| --- | --- | --- |
| AWS KMS | `org_uuid` condition in the key policy | The organization UUID without the `org_` prefix |
| Google Cloud KMS | Organization label on the key | The organization ID in lowercase |
| Azure Key Vault | Organization tag | Set on the key's current version |

Her note becomes three lines, one per provider, and she reruns **Verify** in the Claude Console for each client after correcting its key.